A wholesale bakery has a busy month with many supplier bills, and its operations lead wants to know that the close covered all of them, not only the first batch returned. Each read from the Xero connector returns one page of results. The month-end-prep skill in Anthropic's Small Business plugin tells Claude to request the month in one call per bank account and one call per document type, then keep paging until the response says there is no more.

For the register, that means `get_bank_account_transactions` for each bank account, plus `get_bills` and `get_invoices` with `include_line_items=true`. The mistake the skill warns against is stopping at the first page and calling the register complete, which would leave the later pages out of the close.